Counterparties and non-privileged audiences are the two groups that should never see quotations from a freedom-to-operate triage memo, the first-pass analysis of potentially blocking patents. The stated reason is brief: "This is a privileged research document." The rule belongs to `/ip-legal:fto-triage`, a skill in the ip-legal plugin of Anthropic's claude-for-legal repository, which does not quote what it produces to either group.